# Admin Briefing: Embedded Partner Apps in Claude

**What changed.** Anthropic's announcement of November 10, 2026 said that partners can now embed their apps directly in Claude. The feature extends interactive connectors, which bring connected tools into Claude. A user and Claude can share the same tool and the same screen without switching tabs. If the connector supports it, the user opens the tool next to the conversation or takes it full screen, then asks Claude to work alongside and make changes directly.

**Where and when it appears.** Anthropic described the features as rolling out on all plans, both on the web and in the Claude desktop app. They belong to the new Claude experience, which brings chat and Cowork together. A user sees them once that user's account is updated with the new Claude or once the organization turns it on.

**How Claude's edits are approved.** Users can ask Claude to modify a page, row or file that they have open. Approval works the same way as it does for a connector's actions. The tool shows Claude's changes as they are made, which lets the user continue working beside Claude.

**What admins control.** An organization that already allows all of a connector's tools will see that connector's new features appear as they roll out. Admins who want to restrict a connector's tools do so by the same method they used before the November 10, 2026 update.